**What's a "card" in Claude, and when would I see one?**

Cards are ready-made answers for everyday requests. Examples include the weather, places shown on a map, a recipe that comes with a step-by-step cooking mode, and a draft that you can send from your email. The apps you connect to Claude can supply cards as well. A card is one of several forms a Claude response can take, next to plain text, inline visuals, artifacts and downloadable files. Claude answers in the form the task calls for, so ask for what you need, such as a recipe you can cook from.